**`user` in Compliance API project details**

`user` is an object-or-null field in the Claude Compliance API's response to `GET /v1/compliance/apps/projects/{project_id}`. It describes the project's creator with two strings: `id`, the user identifier (a tagged ID), and `email_address`. It is null if the creator's account has been deleted, or if the creator is no longer a member of an organization that the API key may read.

```json
{
  "user": {
    "id": "user_01WxYzAbCdEfGhJkMnPqRsTu",
    "email_address": "jane.doe@example.com"
  }
}
```